**What does a phishing attack on an MCP server's OAuth link actually look like?**

*We use URL elicitation so users can connect a third-party service. A colleague says it can be phished. Walk me through it?*

The Model Context Protocol (MCP) specification (2026-07-28) describes this attack on unmitigated URL mode elicitation, the mode that sends users to an external URL, when the server acts as an OAuth client of a third-party service:

1. Alice, a malicious user of a benign server, triggers an elicitation.
2. The server generates an authorization URL.
3. Alice's client displays it and asks for consent.
4. Alice doesn't open it. She tricks Bob, another user of the same server, into clicking.
5. Bob completes the authorization, believing he is authorizing his own connection.

Servers **MUST** ensure that the user who starts the elicitation is the one who completes the authorization flow.